**Where do the weights and scores go? I filled in a variant manifest for the claude-for-manufacturing plugin and can't find columns for them.**

They don't go in the manifest. In the claude-for-manufacturing plugin, in the GitHub repository anthropics/claude-plugins-official, the variant manifest is a handoff contract: a defined data shape that the `design-space-explore` skill emits and the `trade-study-report` skill consumes. It carries the design variants and their measured properties, such as the mass or volume of each one.

Criteria, weights and scores are deliberately absent from it. Those three belong to the trade study matrix, which `trade-study-report` loads separately. A manifest with no scoring columns is therefore the expected shape, whether the skill generated it or a person typed it by hand.